Oluwaseun leads a backend team whose members keep asking him about unrequested cards offering plugins in their Claude Code cloud sessions. He wants the cards to stop appearing.

Permission rules handle this: denying the `SearchPlugins` and `SuggestPluginInstall` tools stops Claude from suggesting plugins. In a session that reads the repository's `.claude/settings.json`, he commits both names under `permissions.deny` in that file:

```json
{
  "permissions": {
    "deny": ["SearchPlugins", "SuggestPluginInstall"]
  }
}
```

One condition overrides this. If the managed settings that apply to the session set `allowManagedPermissionRulesOnly`, Claude Code ignores the permission rules in the repository's `.claude/settings.json`, these deny rules included. The rules then belong in those managed settings. For a session with several repositories or a cloud thread in a project, he should check which settings reach the session.